**Q: Without turning on the `clear_at` beta, where do I stick a recurring "check the schema first" note in my SQL agent's tool loop?**

Put it inside the user message that returns the tool output, as a `text` block after the `tool_result` blocks. This is the Claude API route when `mid-conversation-system-clear-at-2026-08-21` is not enabled.

```json
{"role": "user", "content": [
  {"type": "tool_result", ...},
  {"type": "text", "text": "Check the schema before writing a query."}
]}
```

Keep every earlier copy in the history, since removing one makes the prompt cache miss from that point. Claude Sonnet 5.5 can ignore these reminders, so on that model do not attach one after every tool result.